**What happens in Rori when a kid wanders off topic? And does it do anything beyond math problems?**

Anthropic's case study on Rising Academies covers both. When a student asks Rori, the organization's math tutor, an off-topic question, Claude uses retrieval augmented generation (RAG), a technique that draws on retrieved material when writing a reply, to keep the interaction appropriate and educational and to redirect the conversation to learning objectives. Beyond math, Claude powers soft-skill discussions in Rori about learning mindset, normalizing mistakes in the learning process, and goal-setting. The system incorporates strict safety guardrails specifically designed to protect young users throughout these interactions.